**Q: I assumed HTML option previews in the TypeScript Claude Agent SDK were full web pages with their own stylesheets and scripts. Is that right?**

No. When `toolConfig.askUserQuestion.previewFormat` is `"html"`, the `preview` field on an `AskUserQuestion` option (one choice in a clarifying question from Claude) holds a styled `<div>` fragment rather than a whole document. The SDK rejects `<script>`, `<style>`, and `<!DOCTYPE>` before your `canUseTool` callback runs.

Here is an option with an HTML preview, styled through `style` attributes:

```json
{
  "label": "Compact",
  "description": "Title and metric value only",
  "preview": "<div style=\"padding:12px;border:1px solid #ddd;border-radius:8px\"><div style=\"font-size:12px;color:#666\">Active users</div><div style=\"font-size:28px;font-weight:600\">1,284</div></div>"
}
```

Not every option gets a preview, so test the field for `undefined` before you render it.